Tomás, a freelance mobile developer, has installed the partner-built Zoom plugin from Anthropic's repository anthropics/knowledge-work-plugins. He knows it holds guidance on putting meetings into a cross-platform phone app, and he wonders whether he calls that guidance up himself or whether certain wording relates to it.

The answer is in the front matter of the `zoom-meeting-sdk-react-native` skill. It is marked `user-invocable: false`, so it is not offered as something the user invokes directly, and it lists six trigger phrases:

```yaml
user-invocable: false
triggers:
  - react native meeting sdk
  - zoom react native
  - meetingsdk-react-native
  - join meeting in react native
  - start meeting with zak
  - zoom mobile sdk wrapper
```

The phrases cover the framework, the package name, joining a meeting and the ZAK-based host start. A request from Tomás about how to "join meeting in react native" contains one of them word for word.